**I maintain a shared wrapper where callers choose the Claude model. Can I leave thinking retention unset and trust the API?**

Better not to. Without the `clear_thinking_20251015` strategy, the Claude API applies a default that varies by model class. Claude Opus 4.5 and later keep all prior thinking, for example, while Claude Haiku 4.5 keeps thinking only for the turn in progress. The same wrapper would therefore treat earlier thinking differently from one caller to the next. The `clear_thinking_20251015` strategy overrides the per-model default, so code that runs across multiple model classes should include it and set `keep` explicitly. It is part of context editing, in beta, so send the `context-management-2025-06-27` header too.